**The URL says `locations/global`. Doesn't that mean I can't control where inference happens on Claude Models on Google Cloud (Anthropic managed)?**

It doesn't mean that. The location in the URL and the place where inference runs are separate things on Claude Models on Google Cloud (Anthropic managed). The location setting, read from `ANTHROPIC_GOOGLE_CLOUD_LOCATION` or the `ant` flag `--google-cloud-location`, defaults to `global`, and you should leave it there.

US-only inference is controlled by a request parameter. Set `inference_geo: "us"` on the request, and the URL keeps saying `locations/global`. The parameter goes on each request, so every call that should run in the US only needs to include it. Changing the location value is not the way to get that result.